**Q: I set `thinking.block_binding.prefix_mismatch_behavior` to `"drop_block"` and my Claude Fable 5.2 errors vanished. Problem solved for good, right?**

Treat it as temporary. That beta setting, enabled with the `thinking-binding-controls-2026-08-01` header, makes the Claude API drop thinking blocks that fail the prefix check rather than return a 400 error. The check still fails because your code is changing something ahead of those blocks: the `system` prompt, the `tools`, or an earlier message.

Dropping blocks has a cost, since it can raise output tokens. On Claude Fable 5.2 and Claude Mythos 5.2, keep `"drop_block"` in place only while you find and fix the edit. The response's `input_transformations` array lists which blocks were dropped.